**Q: When a background agent in Claude Code is in the middle of a long command and gets sent a message, does the command get killed so the agent can read it?**

No, the command keeps running. Claude Code 2.1.317 (November 3, 2026) changed SendMessage, which delivers messages to agents, so that a message to a running background agent arrives earlier. To make that possible, the agent's running command moves to the background without being stopped. Suppose a background agent is running a slow test suite and is sent new instructions: under the 2.1.317 change, the test command moves to the background and continues, and the message reaches the agent sooner than it did in earlier versions.